# A slash command that writes a settings file

Anthropic's claude-plugins-official repository on GitHub contains plugin-dev, a toolkit for developing Claude Code plugins. One of its seven skills, plugin-settings, covers configuration patterns that use `.claude/plugin-name.local.md` files. Among that skill's examples is a slash command stored in create-settings-command.md and titled "Create Plugin Settings". It helps users produce a `.claude/my-plugin.local.md` settings file from their own preferences. The name `my-plugin` is only the example's placeholder for a plugin name.

The command file opens with frontmatter, the block of YAML between `---` lines at the top of a markdown file:

```yaml
---
description: "Create plugin settings file with user preferences"
allowed-tools: ["Write", "AskUserQuestion"]
---
```

The `description` field states the command's purpose in one line. The `allowed-tools` field lists the two tools the command works with: AskUserQuestion gathers the preferences, and Write creates the file.

The body of the command lays out four steps in order:

1. **Ask the user for preferences**, using AskUserQuestion.
2. **Parse the answers** that AskUserQuestion returns.
3. **Create the settings file** with the Write tool.
4. **Inform the user** about the result.

Each listed tool lines up with one step. AskUserQuestion belongs to the first, where the configuration is collected, and Write belongs to the third, where `.claude/my-plugin.local.md` is created. The second step bridges them by extracting values from the question result, and the fourth closes the command with a message to the user.